**Q: Is there some way in Zoom RTMS to find out when somebody begins or finishes sharing their screen?**

Yes, RTMS has screen share events for this. The Zoom plugin in Anthropic's knowledge-work-plugins repository documents them in its RTMS webhooks reference under the heading "Screen Share Events (via msg_type 5)". Your client subscribes to them, and it then receives two events. `SHARING_START` arrives when a participant starts screen sharing, and `SHARING_STOP` arrives when a participant stops. These are separate from events such as `meeting.rtms_started` and `meeting.rtms_stopped`, which mark an RTMS stream being ready for a meeting and that stream ending.